A hotel concierge chatbot needs two small edits in one file: its answers should point back to the house-rules document they came from, and the model name near the top has to change. The developer wonders whether such minor work in Claude Code gets Anthropic's current reference material or whether he must ask for it.

Either edit activates the `claude-api` skill automatically. That Agent Skill, bundled with Claude Code, gives Claude up-to-date reference material for building on the Claude API. It triggers when a developer adds, modifies, or tunes a model reference or a Claude feature in a file. The features that count are prompt caching, adaptive thinking, compaction, tool use, batch, files, citations, and memory.

Pointing back to the house rules means adding citations, and the new model name modifies a model reference, so no command is needed.